No server-side fallback exists for Claude Haiku 5.5, which matters because the model runs safety classifiers able to decline a request. An application that assumes every Messages API response holds a normal answer needs a branch for the declined case before it moves from Claude Haiku 4.5 or an older Haiku model. That branch tests the response's stop reason field for this value:

```text
stop_reason: "refusal"
```